`/v1/compliance/apps/chats/generated-files/*` covers the Claude Compliance API's generated-file endpoints, the place to request content or metadata for anything in a chat message's `generated_files` array. Every ID in that array is accepted, in either the `claude_gen_file_...` or the `claude_file_...` form. An ID of a form they don't take gets a 400 `invalid_request_error` that repeats the value sent, as with this chat ID:

```text
Invalid claude_gen_file_id format: 'claude_chat_01H5CWunD7RpVJ5bHa8RCkja'
```